# How to Troubleshoot JWT Authentication in the Zoom Windows Meeting SDK

The Windows Meeting SDK authentication guide in the Zoom plugin, a partner-built plugin in Anthropic's knowledge-work-plugins repository, gives four steps for an app that fails to authenticate with its JWT (JSON Web Token). They come in this order.

**1. Check the token.** Print its length and its first 30 characters.

```cpp
std::cout << "JWT length: " << jwt_token.length() << std::endl;
std::cout << "JWT preview: " << jwt_token.substr(0, 30) << "..." << std::endl;
```

The guide's expected output shows a token that starts with `eyJ`:

```
JWT length: 358
JWT preview: eyJhbGciOiJIUzI1NiIsInR5cCI...
```

**2. Verify what `SDKAuth` returns.** The call `g_authService->SDKAuth(authContext)` gives back an `SDKError`. With `0` (`SDKERR_SUCCESS`), the app should wait for the callback. A non-zero value is an immediate error, and the JWT format is the thing to check.

**3. Confirm that the callback fires.** The SDK reports the authentication result through `onAuthenticationReturn`. Put a log statement on its first line.

```cpp
void onAuthenticationReturn(AuthResult ret) override {
    std::cout << "*** CALLBACK RECEIVED ***" << std::endl;  // First line!
    // ... rest of code ...
}
```

If "CALLBACK RECEIVED" is never printed, the app needs a Windows message loop.

**4. Test the network.** Before calling `SDKAuth`, try to access zoom.us or check the internet connection. The guide's snippet marks where this goes:

```cpp
// Before SDKAuth
std::cout << "Testing network..." << std::endl;
// Try to access zoom.us or check internet connection
```